**Writing a validator for the workflow event order: created, then running, then maybe idle. Should idle-before-running be flagged as invalid?**

No, that order is legitimate. In Claude Managed Agents (beta), `workflow_run.created` announces a dynamic workflow run and a status event follows it, but the first status isn't guaranteed to be `workflow_run.status_running`. A run that is idle from the start might get `workflow_run.status_idle` first. Here `idle` is the name of the paused state.

Your validator should allow both of these openings for a given `workflow_run_id`:

```text
workflow_run.created, workflow_run.status_running
workflow_run.created, workflow_run.status_idle
```

The ordering rule you can enforce is at the other end: `workflow_run.status_ended` is always the run's last status event.